A continuous-improvement lead wants to know whether last month's changeover project is holding. His plant counts some products in pieces and others in kilograms, so one combined output line would mean little.

The Trend panel of the Operations Command Center, built by the morning-plant-pulse skill in Anthropic's Claude for Manufacturing plugin, shows each series over the last 14 and the last 30 production days. It draws on the stored `pulse_days` records and never on a previously published page. The series are:

- OEE, with availability, performance and quality as separate lines
- Output against plan, one series per unit of measure, never summed across units
- Downtime minutes, from ranked records only

His pieces and kilograms therefore appear as two separate output series.